As a log of actions, the Activity Feed in Anthropic's Compliance API answers who did what and when. It covers authentication, chat creation, file uploads, project changes, administrative actions, and similar resource events. It holds neither the prompt text that users typed nor the responses Claude gave. That content lives behind the chat, message, and file endpoints, which need a Compliance Access Key carrying the `read:compliance_user_data` scope and which serve Claude Enterprise content only.